**Most of my Claude calls in C# are fine with the default retry behavior, but one nightly job should try a bit harder. Do I need a second client just for that?**

No second client is needed. The Anthropic C# SDK retries certain errors up to two times by default, and `MaxRetries` changes that number. For your nightly job, override it on that one call through `WithOptions`, which reuses the same connection and thread pools and leaves the original client unchanged:

```csharp
var message = await client
    .WithOptions(options => options with { MaxRetries = 3 })
    .Messages.Create(parameters);
```

Here `parameters` is the job's `MessageCreateParams`. If you later decide that every call should get the higher count, set the property when you construct the client:

```csharp
using Anthropic;

AnthropicClient client = new() { MaxRetries = 3 };
```